# Troubleshooting: a managed MCP server fails before any sign-in window opens

**Applies to:** remote managed MCP servers that an administrator configures for Claude Desktop. MCP stands for Model Context Protocol.

**Where to look.** Sign-in errors show up in Claude Desktop itself or in `main.log`, a file in the logs directory on the user's device. For a network failure, find the `[error]` line that contains both the server's name and the word `failed`.

**Symptom A: a block page in the log.** No sign-in window appears, and the user sees one of these messages:

- "Couldn't connect to {server}. Try again later. If it keeps failing, ask your IT admin whether a firewall or proxy is blocking MCP traffic." (Claude Desktop 5.1231.0 or later)
- "Connection to server failed. You can try again."

Starting at the `[error]` line, `main.log` shows an HTML block page from your network. A firewall or secure web gateway stopped the request before sign-in began. An allowed host doesn't rule this out, because such equipment can classify the connection as MCP traffic and block it anyway. Send the block page to your network team, ask them to allow MCP traffic to the server's host, and have the user sign in to the server again.

**Symptom B: a content type error.** The `[error]` line reads:

```text
Unexpected content type: text/html
```

A web page came back with a success status where the MCP server's response belonged, and the log didn't record the page. It may be a block page from your network, or it may be a website that the entry's **URL** points to. Confirm first that **URL** is the MCP server's endpoint. If it is, ask the network team whether a firewall or secure web gateway blocks MCP traffic to that host, and if one does, ask them to allow that traffic.